The server log of a self-hosted Claude Managed Agents deployment is read with a different command on each platform. On Kubernetes:

```
kubectl -n cma-server logs -l anthropic.com/role=server --tail=-1 --prefix
```

On Docker Compose:

```
docker compose logs migrate cma-server
```

When risk detection checks don't run or finish, or its emails don't arrive, search this log before you restart the server.